**When do I undo a round instead of building on it?**

*I've done ML for years but am new to hill-climbing prompts for a Claude app. The cases are split into train, which the analyzer reads, and test, which it doesn't. What are the revert rules?*

Two patterns call for a revert. The first is train rising while test doesn't: the edit overfit to the transcripts the analyzer (the step that reads failures and proposes changes) looked at. Undo it and come at the problem from another angle next round. The second is a round that also drops on train. Roll that back before starting the next round, rather than piling further edits on a variant that already regressed.